Checking who is calling a private Model Context Protocol (MCP) server remains the job of that server, even when requests arrive from claude.ai over a tunnel. Each server should therefore require OAuth. An authorization server that also sits on the private network is no obstacle, since sign-in can be routed through the tunnel too. The reason for this practice is that MCP tunnels in Claude Enterprise perform no caller authentication themselves.